**I keep an internal list of which Claude products are ZDR-eligible. Where should I confirm it's still accurate?**

Two places give the most up-to-date answer: your contract terms and your Anthropic account representative. Refer to the first or contact the second to verify which products and features are eligible for zero data retention (ZDR), the arrangement under which Anthropic doesn't store prompts or responses at rest after the API response is returned, except to comply with law or combat misuse.

Note on your list which arrangement each entry means. Anthropic offers both legacy zero data retention (Legacy ZDR) and Enterprise Frontier Safeguards (EFS ZDR), which is in beta. While EFS ZDR rolls out, "ZDR" in Anthropic's documentation outside the Enterprise Frontier Safeguards guide refers to Legacy ZDR.